# How to Mount a GitHub Repository in a Managed Agents Session with cURL

To give a Claude Managed Agents agent a repository to work on, attach the repository when you start the session. A session is one run of an existing agent in an environment, so create both of those first. Managed Agents requests use the beta header `managed-agents-2026-04-01`.

**1. Collect the common headers.**

```bash
HEADERS=(
  -H "Content-Type: application/json"
  -H "x-api-key: $ANTHROPIC_API_KEY"
  -H "anthropic-version: 2026-10-21"
  -H "anthropic-beta: managed-agents-2026-04-01"
)
```

**2. Create the session with the repository listed under `resources`.**

```bash
curl -X POST https://api.anthropic.com/v1/sessions \
  "${HEADERS[@]}" \
  -d '{
    "agent": { "type": "agent", "id": "agent_abc123", "version": 1 },
    "environment_id": "env_abc123",
    "async_tools": { "type": "enabled" },
    "title": "Code review session",
    "resources": [
      {
        "type": "github_repository",
        "url": "https://github.com/owner/repo",
        "mount_path": "/workspace/repo",
        "authorization_token": "ghp_...",
        "checkout": { "type": "branch", "name": "feature-branch" }
      }
    ]
  }'
```

**3. Fill in the resource fields for your project.**

- `type` is `github_repository`, and `url` is the repository address.
- `mount_path` names the location where the repository is mounted, which is `/workspace/repo` in this request.
- `authorization_token` carries your GitHub token. Replace the `ghp_...` placeholder with a real one.
- `checkout` picks the branch. It is an object with `"type": "branch"` and the branch's `name`.

**4. Review the remaining top-level fields.** The `agent` object identifies the agent, and the same object can be sent without `version`. The `environment_id` names the environment, `async_tools` is set to `{"type": "enabled"}`, and `title` labels the session.

A `budget` object can go in the same body if you want a hard spend cap. Settle that question before sending the request, because a budget can be added only at session creation.